**Q: I've built models for years with columns like FY-1 and FY-2, but I gather the S&P Global tear-sheet skill insists on real year labels. True?**

True. The `tear-sheet` skill in the S&P Global plugin (in Anthropic's anthropics/financial-services repository) labels fiscal years with actual years, such as FY2022, FY2023 and FY2024, and never with relative labels like FY-2 or FY-1. Two related number conventions apply to the same Word documents. Negative values appear in parentheses, for example (2.3%), and percentages are shown to one decimal place. A tear sheet with three years of history would thus name each fiscal year outright in its column headings.